Leaving a required value out of a Zoom OAuth request leads to one of two messages. If the header lacks the grant type that OAuth requires, Zoom answers "Missing grant type." and the grant type needs to be entered in the header. If the client ID and client secret are missing from the header or the request parameter, the answer is "Client ID or client secret is missing.", and both places should be checked. The Zoom plugin's `oauth-errors.md` reference files both messages under the same code, 4706.